A data analyst named Tomasz asks Claude Code to tidy up a reporting script. Two lines into the reply he sees that Claude has understood him to mean a different file. His habit so far has been to sit and wait for the whole answer to finish, then explain the mistake.

He doesn't need to wait. In Claude Code, one press of Esc interrupts Claude mid-response and lets him type again, so he can name the right file straight away. The number of presses matters: a single Esc is the interrupt, while Esc pressed twice opens the rewind/checkpoint menu for rolling back to an earlier point in the session. Because key bindings differ slightly between terminals and IDEs, Tomasz can press `?` inside a session to see the exact list for his setup.